# Choosing a time filter for Compliance API local sessions

`GET /v1/compliance/apps/sessions/local` in the Claude Compliance API filters on two different moments in a session's life. The choice depends on whether the question is about when sessions began or when they were last used.

| Question | Filter | Compares |
|---|---|---|
| Began strictly after a time? | `created_at` with `gt` | first inference call |
| Began at or after a time? | `created_at` with `gte` | first inference call |
| Began strictly before a time? | `created_at` with `lt` | first inference call |
| Began at or before a time? | `created_at` with `lte` | first inference call |
| Active since a previous pass? | `updated_at` with `gte` | last inference call |

All five take RFC 3339 timestamps with a required UTC offset.

**Pick `created_at`** to select sessions by start time. For adjacent windows, pairing `gte` with `lt` puts a shared boundary instant in exactly one window. Keep in mind that a session's `created_at` field is its earliest *retained* call. When a session's activity spans the retention boundary of its child organization, older calls stop being reflected, and `created_at` becomes the first call strictly after the boundary, never the boundary itself.

**Pick `updated_at.gte`** to poll. It is the only operator available on `updated_at`, and later activity can add a session to the result but cannot remove one. The field behind it is the UTC time of the last retained call, always at or after `created_at`. Retention drops the oldest calls only, so `updated_at` is untouched by the boundary until the whole session has aged out.

**Use both** to find sessions that began within a window and were active recently. Adding `updated_at.gte` to `created_at` filters alters neither the ordering nor the pagination.